**Opening the Import from Claude wizard**

The **Import from Claude** wizard copies claude.ai chats and projects, plus earlier local sessions, into Claude Desktop on third-party (3P). To open it, go to **Settings > Import & export** in Claude Desktop and click **Import…**. The app must be installed and running in third-party mode, and the administrator must have turned import on by setting `claudeAiImport` with `enabled` set to `true` in the managed configuration.